# Worked example: following one cost estimate through a Claude Agent SDK session

An application on the Claude Agent SDK makes two `query()` calls. The dollar amounts are invented to show the arithmetic.

**First call.** Suppose the tokens come to $2.00 at list price and a web search adds a $0.05 per-request fee. Every response's `usage` reports `inference_geo: "us"`, so data residency pricing applies. From TypeScript Agent SDK v0.3.239 or Python Agent SDK v0.2.144 onward, the SDK scales only the tokens: $2.00 × 1.1 = $2.20. The search fee is added as is, giving $2.25.

**Reading the total.** The figure arrives as `total_cost_usd` on the result message that ends the agent loop, `SDKResultMessage` in TypeScript or `ResultMessage` in Python. One result per call is typical, but the application should not assume it. In single message input mode, a subagent or background command that outlasts the final turn can add another, and in streaming input mode each user turn emits one. Taking the last nonzero `total_cost_usd` gives this call's estimated total with no per-step accounting.

**Second call.** It costs $1.00 on its own. What it reports depends on how it started:

- With the `resume` option and the first call's session ID, it belongs to the same session and reports $3.25, the whole session's spend. Adding $2.25 to that would count the first call twice.
- As an independent call, it reports $1.00, and the application adds the two results itself.

**How far to trust $3.25.** The SDK worked it out locally from the price table bundled when it was built, or from a `modelPricing` table if one is in effect. A price change, a model the installed version does not recognize, or a billing rule the client cannot model would each make the actual charge differ.